`/ip-legal:fto-triage`, the freedom-to-operate triage skill in Anthropic's claude-for-legal ip-legal plugin, does not adjudicate whether a patent is valid. It may note known proceedings before the PTAB (the Patent Trial and Appeal Board), which is as far as it goes on the subject. The skill offers no opinion on novelty, obviousness, § 112, § 101, or enablement for any patent that the triage surfaces.